**My Java cleanup job deletes Managed Agents environments at the end of each run. Can it do that at any time?**

No, there is a precondition. With the Anthropic Java SDK, deleting a Claude Managed Agents environment works only if no sessions reference it. A session references an environment through the `environmentId` it was created with, so an environment with such sessions attached can't be deleted.

```java
// Requires that no session references this environment
client.beta().environments().delete(environment.id());
```

Have the job account for those sessions before it makes this beta call. If some of them need to carry on, use `client.beta().environments().archive(environment.id())` in place of the delete. An archived environment becomes read-only and its existing sessions continue.